**"Sampling responses from Claude beyond the max tokens limit"**

This Claude Cookbook notebook, published on May 8, 2024, shows how to get a response longer than the `max_tokens` limit of one Claude API request. Its method is prefill: the cut-off response is sent back as an assistant message at the end of a second request, and Claude continues writing from that point. The notebook runs on `claude-haiku-4-5`, a legacy model, because only Claude Haiku 4.5 accepts this assistant-prefill continuation. Claude Opus 5.5, Claude Sonnet 5.5, Claude Fable 5.1 and Claude Haiku 5.5 all return a 400 for a request that ends with an assistant message.